PubMed has four assigned uses in the Intuition Pumps workflow, the research ideation process in the scientific-problem-selection skill of Anthropic's Bio-Research plugin. The skill tells Claude to search it in order to assess how general or specific the problem is, identify relevant methodological advances, find analogous systems or approaches in other fields, and determine the degree of competition. These searches belong to the workflow's Phase 4, Literature Integration, which follows idea generation and the review of common traps.